# Decision guide: HIPAA readiness or Legacy ZDR for Claude in Microsoft Foundry

Anthropic offers Foundry customers HIPAA readiness and legacy zero data retention (Legacy ZDR). The questions below show which to pursue and what HIPAA readiness takes.

**Does your organization handle protected health information (PHI)?**
If so, choose HIPAA readiness. Adding Legacy ZDR on top of it isn't necessary.

**Which hosting option does the deployment use?**
Foundry offers Claude as Hosted on Azure or Hosted on Anthropic, and the choice changes the agreements that you need. A BAA is a Business Associate Agreement.

| Requirement | Hosted on Azure | Hosted on Anthropic |
|---|---|---|
| BAA with Anthropic | Required | Required |
| HIPAA configuration enabled on the Azure subscription | Required | Required |
| BAA with Microsoft | Required | Not among the requirements |

With the requirements for your option in place, Claude in Microsoft Foundry is an eligible service for HIPAA readiness.

**Who enables the HIPAA configuration?**
Request it from your Anthropic account team. Anthropic's HIPAA Implementation Guide, at trust.anthropic.com/resources, gives the requirements and the covered features.

**Will anyone use Claude Code through Foundry?**
Those sessions fall outside HIPAA readiness, so PHI has to stay out of them.

**Is anything else excluded?**
Claude Code is one exclusion among others. Review Anthropic's list of what HIPAA readiness does not cover before any PHI is sent.